**My plan is to start tuning our Claude API prompt and find out along the way whether the eval is sensitive enough. Cases, harness, metrics and grader all check out. Reasonable?**

That is the expensive route. Every one of those four parts can be correct while the eval still lacks resolution, the ability to see an effect of the size your decision depends on. If you learn this after several paid rounds, the money for those rounds is already spent. Test resolution at two points instead: before the first full pass, and again before round 1 of the hillclimb, your loop of repeated changes and re-scoring. The central test compares the eval's noise with both the room left to improve and the smallest gain you would ship on.